**Finding out which Claude Tag Bundles an organization has**

To see an organization's Claude Tag Bundles programmatically, send a GET request to `https://api.anthropic.com/v1/organizations/claude_tag/bundles`. The response holds a page of Bundle records, which in the example response carry fields such as `id`, `display_name` and `instructions`. Bundles that Claude Tag manages on its own behalf do not show up. This operation belongs to the Claude API's beta organization endpoints for Claude Tag, and its name is List Bundles.